**Weird timing: we downgraded from Claude Fable 5.1, everything looked clean, and the preserved-thinking edit appeared later when we routed back. Why so late?**

That delay is expected on the Claude API. Suppose a conversation is downgraded from Claude Fable 5.1 and the switch also brings in an edit, meaning a re-rendered system prompt, a re-rendered tool list, or stripped `thinking` blocks. The edit is then reported only on the next Claude Fable 5.1 turn. A quiet downgraded turn therefore doesn't show that your history was left intact. When the report arrives (`system_rerendered`, `tool_set_changed`, `tool_schema_changed` or `predecessor_missing`), trace it back to what your code changed at the downgrade, and include the return to Claude Fable 5.1 when you test the route.